**Discovering which states and templates exist**

A developer working with the email agent demo from anthropics/claude-agent-sdk-demos can ask its HTTP API what the UI State system holds, using a different route for each question. To see the available component templates, the request is `GET /api/component-templates`. The definitions of state structures, called UI state templates, come from `GET /api/ui-state-templates`. For the complete list of UI states themselves, the route is `GET /api/ui-states`, with a plural `states` and no ID in the path.